Priya runs a small analytics team and wants an agent to do its routine work overnight and to log into the command-line tools her team already uses. Until now she assumed she would need her own job scheduler and some way of pasting API keys into the agent's setup.

Anthropic announced two Claude Managed Agents features that cover both needs. Scheduled deployments run an agent on a schedule so that routine work completes automatically. Environment variables in vaults let an agent securely access CLI tools and other authenticated services. At the announcement, both features were available in public beta on the Claude Platform. Anthropic points new users to its documentation to learn more, or to the Claude Console to deploy a first agent.